Task 3 of the initiating-coverage skill in Anthropic's financial-services repository calculates five valuation multiples for every peer in its comparable companies analysis. EV is enterprise value, LTM means Last Twelve Months and NTM means Next Twelve Months, with NTM inputs being estimates:

```
EV/Revenue (LTM) = Enterprise Value / LTM Revenue
EV/Revenue (NTM) = Enterprise Value / NTM Revenue (est.)
EV/EBITDA (LTM) = Enterprise Value / LTM EBITDA
EV/EBITDA (NTM) = Enterprise Value / NTM EBITDA (est.)
P/E (NTM) = Market Cap / NTM Net Income (est.)
```